**Questions and answers: timeouts on the Claude API**

*What does the Anthropic SDK do about long calls on its own?*
It does two things. For non-streaming Messages API requests, it validates that the call is not expected to exceed a 10-minute timeout. It also sets a socket option that turns on TCP keep-alive.

*My integration talks to the API without an SDK. Does keep-alive matter to me?*
It can. On some networks, configuring a TCP socket keep-alive reduces the harm done by idle connection timeouts, so a direct integration may benefit from setting one.

*Can I avoid needing a steady connection at all?*
The Message Batches API allows it. Results are collected by polling, which helps manage the risk of network trouble because no uninterrupted connection is required.

*What about the server's own time limit?*
Resumable Messages, currently in beta, address requests that can reach it. Once the feature is enabled, such a request finishes with status 200 and `stop_reason: "server_timeout"` rather than a `timeout_error`. Code that watches for the limit should look at `stop_reason`.

*An error response came back. Where is its request ID?*
The SDK error holds it, under a name that differs by language:

- Python, Ruby: `request_id`
- TypeScript: `requestID`
- C#, Go: `RequestID`
- Java: `requestId()`
- PHP: `getRequestID()`
- Rust: `request_id()`

Include the value when you contact support about that request.